**Claude got 83 percent on our pile of oddball tickets and 87 percent when we stripped tickets down to a title and a short blurb. Good or bad?**

One result passes and the other falls short of its suggested target.

The oddball pile tests edge case handling, meaning routing accuracy on unusual or complex tickets. The goal on such a test set is at least 80 percent, so 83 clears it.

The stripped-down run tests prompt efficiency, or how well Claude routes with minimal context. Its target is at least 90 percent accuracy with only the ticket title and a brief description, so 87 misses. That criterion applies where minimizing token count is crucial, and you measure it by varying how much context you provide.